Who joined a Claude Enterprise organization most recently? The Admin API orders its member list newest first, so the opening lines printed by the Python program below answer the question. Every line shows a member ID, an email address and, in parentheses, the organization role. With `ANTHROPIC_API_KEY` set to an Admin API key, the method doing the work is `client.organization.users.list`.

```python
import anthropic

client = anthropic.Anthropic()
users = client.organization.users.list(limit=20)
for user in users:
    print(f"{user.id}: {user.email} ({user.role})")
```